Listing a code host in `sandbox.network.deniedDomains`, or using a managed domain allowlist without `api.bitbucket.org`, are two ways a web API call from Claude Code's `/ship` command can be stopped on GitLab, Bitbucket, or Azure DevOps. `/ship` then doesn't commit or push by itself. You can edit a network setting if the person who set it agrees; if not, or if the cause isn't a network setting, push the branch by hand. Claude Code words this cause as `Claude Code's network settings, your organization's policy`.